**We run cloud reviews on a big codebase, and a colleague told me Claude Code now waits 45 minutes for them instead of half an hour. Is she right?**

She is. Claude Code 2.1.260 extended the wait for long-running cloud reviews to up to 45 minutes, where the previous limit was 30. The longer wait covers both ways of starting the review: the `/ultrareview` slash command and the `claude ultrareview` command.

The 45 minutes is an upper bound on how long the command waits. A review that needed more than 30 minutes would have outlasted the earlier limit, and 2.1.260 gives it up to 15 additional minutes.